**Prebuilt worker: not an option on Google Cloud**

A prebuilt worker is a ready-made version of the program that carries out an agent's bash and file tool calls in a Claude Managed Agents (beta) self-hosted sandbox. On Claude Models on Google Cloud (Anthropic managed), you don't run a prebuilt worker. You write the worker yourself, and it authenticates with the platform's credentials in place of an environment key. A cloud environment on the same platform leaves you nothing to host.